**Clearing OAuth state while leaving the grant alone**

Wiping a server's OAuth state from the Auth tab of the terminal Inspector can reach beyond your machine. If the authorization server advertises a revocation endpoint, the grant is revoked there too. Someone who wants to reset the Inspector's own state but leave the grant unrevoked at the authorization server can turn that behavior off for one server. In the MCP Inspector TUI, the switch lives on the server's entry and is written `oauth.revokeOnClear: false`.